**Do the general EFS instructions apply as written on Amazon Bedrock?**

*I'm building an EFS platform on Bedrock, and the general EFS guidance keeps talking about workspaces. Can I follow it literally?*

Only with adjustments. The general Enterprise Frontier Safeguards (EFS) pages describe Claude Platform, and a platform serving end customers through Amazon Bedrock has to translate four areas:

- **Workspaces:** a workspace with EFS on corresponds to the end customer's Bedrock project, and a workspace without EFS corresponds to sending requests without a project.
- **Storage:** you set it up through AWS.
- **Safety Case delivery:** Safety Cases, raised when automated review finds possible misuse, come only as files.
- **Safety Case alerts:** use S3 event notifications.

Apply those substitutions whenever you read Claude Platform EFS instructions for a Bedrock deployment.